In the tunnel client's log of a Claude Enterprise MCP tunnel, `relay` stands for Anthropic's tunnel endpoints, so `relay disconnected, reconnecting` records a closed connection to them. The line is normal: Anthropic can close a connection at any time, such as during its own deployments. The client reconnects by itself, and new requests use another open connection. Troubleshoot it as a tunnel client that never connects if the `attempt` value keeps rising, all connections stay down for more than 1 minute, or a pod stops being Ready.